Starting small is safe when writing an adapter for hillclimb eval reports on Claude Platform. A first version can emit just the three required arrays (`metrics`, `variants`, `examples`) and the report comes out fine. Later versions can supply reps, splits, attachments, judge explanations or confidence intervals, and those appear once the data is there. This works because absent fields in `state.json` are hidden by the component that builds `report.html`, the renderer.